**I'm new to skills. What goes in the block at the very top of a skill made by data-context-extractor?**

That block is the frontmatter. In the example skill from `data-context-extractor`, part of the `data` plugin in Anthropic's anthropics/knowledge-work-plugins repository, it has two fields, `name` and `description`. For the fictional company ShopCo it reads:

```markdown
---
name: shopco-data-analyst
description: "ShopCo data analysis skill for Snowflake. Provides context for querying e-commerce data including customer, order, and product analytics. Use when analyzing ShopCo data for: (1) Revenue and order metrics, (2) Customer behavior and retention, (3) Product performance, or any data questions requiring ShopCo-specific context."
---
```

The description names the company and its warehouse, Snowflake, and says what context the skill provides. It then lists numbered "Use when" triggers covering revenue and order metrics, customer behavior and retention, and product performance.